An airline catering company issues certificates for all its servers from its own tooling, including the two machines that connect Claude to its meal-planning tools. A developer found a routine where one machine renews and the files get copied to the other, and wonders whether to adopt it.

That copy routine in Claude Enterprise belongs to MCP tunnels whose server certificate is issued by the setup component. In that case only the first Docker Compose host, the one set up first, renews it, about every 60 days, and added hosts receive copies. The catering company issues the certificate itself, so the rule is different: renew the server certificate on each host. The developer adds both machines to the company's renewal process rather than relying on the first host to refresh it.